**If the numbers don't add up, will the roll-forward skill in anthropics/financial-services just drop in a balancing entry?**

No. The roll-forward skill in Anthropic's anthropics/financial-services repository says the schedule must foot, meaning the lines must add up to the ending balance:

```
X + A + B − C − D + E + F = Y
```

X is the beginning balance, A additions, B accruals booked this period, C reversals of prior accruals, D payments or settlements, E reclasses or adjustments, F FX translation, and Y the ending balance per the general ledger. When the equation fails, the skill treats the gap as an unexplained item, and its instruction to Claude is "surface it, don't plug it." The difference gets reported openly instead of being forced to zero.